Sonnet and Haiku models both appear among those that support structured outputs, the Claude Platform feature for responses that follow a JSON schema sent with the request. Four IDs are Sonnet models: `claude-sonnet-5-6`, `claude-sonnet-5-5`, `claude-sonnet-5` and `claude-sonnet-4-6`. Two IDs are Haiku models: `claude-haiku-5-5` and `claude-haiku-4-5-20251001`. The feature's status is stable.